# Timeline: The Five Minutes After a User Clicks "Allow" in Zoom OAuth

An authorization code is the temporary value that an app trades for an access token and a refresh token. This sequence follows the token-lifecycle guide in the OAuth skill of the partner-built Zoom plugin (anthropics/knowledge-work-plugins).

**The click.** The user selects "Allow", and Zoom issues the authorization code. It expires in 5 minutes.

**Arrival at the app.** The guide's example `/callback` handler reads `code` from the query string and exchanges it at once. Codes work one time only, so the guide says not to cache them, store them or put off the exchange.

```javascript
app.get('/callback', async (req, res) => {
  const { code } = req.query;

  try {
    const response = await axios.post('https://zoom.us/oauth/token', {
      grant_type: 'authorization_code',
      code: code,
      redirect_uri: process.env.REDIRECT_URI
    }, ...);

    await saveTokens(response.data);

  } catch (error) {
    if (error.response?.data?.error === 'invalid_grant') {
      res.send('Authorization code expired. Please re-authorize.');
    }
  }
});
```

**A successful exchange.** The handler saves the tokens. Unlike the code, these are meant to be kept: for User OAuth and Device Flow, the guide recommends storing them per user in a database and encrypting them at rest with AES-256 as the minimum.

**After minute five.** A code that has not been exchanged by then produces error 4733, "Invalid authorization code", and the user has to authorize again. In the handler, an `invalid_grant` error signals that the code either expired (4733) or was already used, and the user is told to re-authorize.